Legora's legal research capability, as described in the platform's Claude Marketplace listing, searches across two kinds of material: regulatory sources and case law. The listing says the user gets findings organized by jurisdiction. Legal research is the first of four capabilities that Legora, a legal work platform powered by Claude, names there, ahead of contract review, due diligence, and drafting.